**Q: Weird one. An entity shows up in my raw extraction but it's gone from the final graph, and nothing threw an error. Where did it go?**

It was probably left out during entity resolution, the step where Claude clusters name variants. In the Claude Cookbook knowledge graph pipeline (Python, resolving with `claude-sonnet-5-5`), the clusters populate `alias_to_canonical`, a dict from each raw name to its canonical name. A name that appears in no cluster gets no entry, and the node-building loop skips it silently:

```python
for e in raw_entities:
    canonical = alias_to_canonical.get(e["name"])
    if canonical is None:
        continue
```

A production resolver should fall back to a single-element cluster for every unmatched name, meaning the name becomes its own canonical entity, so nothing is lost.